A construction estimating tool already has a large JSON Schema file that describes a bid: phases, line items, materials, and subcontractors nested several levels deep. The developer would like Claude to fill in bids from site notes and wonders whether he must learn a new format to describe the result.

He doesn't. Structured outputs on the Claude API, which make Claude's responses follow a schema, support standard JSON Schema. With JSON outputs, the schema goes in the request's `output_config.format`, and Claude returns matching JSON in the response's text content block.

The support has two conditions. A schema is subject to the API's JSON Schema limitations and also to its complexity limits. An existing file written for a general validator should be compared with both before it is sent. The developer also keeps his own checks on string lengths, which the API doesn't enforce.